# Design note: where session data goes under the HIPAA configuration

This note is for teams planning oversight of Claude Code (local mode) and Cowork (local mode), which are sessions on a member's own computer, in a Claude Enterprise organization with the HIPAA configuration applied. That setting brings both products under the Business Associate Agreement (BAA).

**Covered review path.** Once the Compliance API is turned on for the organization, local sessions from both products can be read through it for up to 30 days. If the organization has zero data retention (ZDR) for Claude Code, Claude Code sessions are not captured there.

**Uncovered export path.** OpenTelemetry export to the organization's own monitoring tools remains available, but the BAA does not cover it and the organization is responsible for whatever it exports. Cowork events contain session content by default, and that content can be left out.

**Usage figures.** Claude Code usage analytics is not available. Members can instead run the terminal reports `/usage`, `/stats` and `/insights`, which are available and covered.

**Closed exits.** A design cannot rely on any of the following, because each is unavailable while the configuration is applied:

- publishing or sharing artifacts, public links included
- exporting a session transcript from Claude Desktop
- uploading files from a Claude Code session to a member's Claude account
- feedback, bug reports, ratings and surveys
- crash and error reports sent to third-party tools

**Data left on devices.** Auto memory in Claude Code and project memory in Cowork are available and covered. They are not synced to the member's account, and they persist on the member's computer until somebody deletes them.